Event notifications from the Resend email platform are set up through webhooks, which an AI agent can create, list, get, update and remove. The agent can also issue a new Resend API key, list existing keys and remove them. Both kinds of administration are features of the Resend connector, the MCP server that Resend lists in the Claude marketplace.